**What should I use as the key and the sequence when storing Compliance API local session messages?**

Use the message `id` (for example `clsm_01J4KpLmNoPqRsTuVwXyZaBc`) as the key, since it stays stable while the turn is retained. For sequence, record the position in which the Claude Enterprise local session messages endpoint returned each message.

```python
rows = [(pos, m["id"]) for pos, m in enumerate(messages)]
```

In this Python line, `messages` is the `data` arrays of all pages joined in the order fetched. `created_at` cannot serve as the sequence. Every message reconstructed from one inference call carries that call's timestamp, so consecutive messages often tie, and re-sorting by time can shuffle them.